During a trial run, a QA tester notices that the chatbot's answer appears all at once after a wait, although he expected the words to flow in as they were written. With the Chat SDK × Claude Managed Agents quickstart (`managed-agents/chat-sdk` in the anthropics/claude-quickstarts repository), this can be expected behavior.

The token-by-token display relies on token previews, called `event_deltas`, from the Claude Managed Agents session. According to the quickstart's README, these previews are gated per organization while the 2026-07-01 Managed Agents update rolls out. An organization without the gate still has a working app: in the README's words, "everything still works and replies arrive whole instead of streaming." Whole replies are therefore what the tester should see if his organization does not have the gate during that rollout.